A Python developer is building a meeting recap service. The notes arrive already divided into agenda items, and each summary claim should link to the item it came from.

The fit is a custom content document with citations turned on, sent through the Claude Messages API. In this document type each supplied text block is one citable unit. With the Anthropic Python SDK and `claude-opus-5-6`:

```python
client = anthropic.Anthropic()

response = client.messages.create(
    model="claude-opus-5-6",
    max_tokens=1024,
    messages=[{
        "role": "user",
        "content": [
            {
                "type": "document",
                "source": {
                    "type": "content",
                    "content": [
                        {"type": "text", "text": "First chunk"},
                        {"type": "text", "text": "Second chunk"},
                    ],
                },
                "title": "Document Title",
                "context": "Context about the document that will not be cited from",
                "citations": {"enabled": True},
            },
            {"type": "text", "text": "Summarize this document."},
        ],
    }],
)
print(response)
```

The developer replaces the two placeholder chunks with agenda items. The document and the instruction share one user message, with the instruction following as an ordinary `text` block.